**Memory use of a `prewarm()` spare**

`prewarm()`, the alpha function in TypeScript Agent SDK v0.3.282 or later, starts a spare Claude Code process that waits until `claim()` binds it to a session. Each spare uses roughly 230 to 260 MB of memory while it waits. The figure is per spare, so it applies again to every additional spare that an application keeps ready.